**Q: What happens if my usage credits run out halfway through a fast mode session in Claude Code? I recall it failing with no explanation at all.**

Your memory matches the old behavior, in which fast mode failed silently when credits were exhausted. Claude Code 2.1.221, released August 4, 2026, changed that: when usage credits run out mid-session, fast mode reports it on the stream. You therefore get an indication of the cause at the point where it occurs, instead of having to guess why things stopped working. If you still see a silent failure, run `claude --version` and check whether you are on a version earlier than 2.1.221.